**I set a plugin tool to `allow` in a `policy-only` entry, expecting Claude Desktop on 3P never to prompt for it again. Users still see prompts. Bug?**

That is expected outside one case. A `policy-only` entry in `managedMcpServers` connects to nothing and sets the tool policy for a plugin's MCP server. When Claude Code is what runs that plugin server, `allow` in `toolPolicy` removes the prompt only in the Claude tab, and only in Manual mode. It does not remove the prompt anywhere else. The other limits on `allow` here match the ones that apply to `permission` in `orgPluginSettings`.